**Who `anthropic_workspace_member` is for**

`anthropic_workspace_member` is the Anthropic Terraform provider resource for a person's membership in a workspace. Use it for people whose organization role is one such as user or developer. It isn't suited to organization admins or billing members, who already hold a role in every workspace. The API rejects a request to add them to a workspace, and it rejects a request to remove them from one.